**We run Inference hooks in Shadow mode and our server timed out several times, yet the Activity Feed shows no entries for those requests. What am I missing?**

Failed requests aren't logged one by one in **Shadow mode**, and the same holds under **Block the request**. Inference hooks (Claude Enterprise) adds an Activity Feed record for a request that proceeded uninspected only when **Enforce verdicts** is on and **Mode** is **Allow the request**.

Under those settings, the record gives one of three reasons for the missing verdict:

* `endpoint_timeout`: the call to your AI security server timed out.
* `endpoint_error`: some other problem occurred calling that server.
* `internal_error`: the failure was on Anthropic's side.